Three analyses of fermentation techniques sit in chef Armand's chat with Claude. He has read and judged them all, and his instinct is to type "the second one is best" and close the window.

The Expert Discernment exercise in Claude Academy's AI Fluency Framework Foundations course asks for more. In it, you request three explanations from Claude on a topic you know well, evaluate them, and then move to feedback and refinement in three parts. First, identify the strongest explanation and tell Claude specifically why it is effective. Second, identify the weakest and give specific feedback on what makes it problematic. Third, work with Claude to create an improved version that addresses the issues you found.

So Armand explains what the second analysis gets right, names the flaws in the weakest one, and builds a better version with Claude.